A CAM programmer gets a 3D file from a customer and no drawing, and she wants an estimate without anyone altering the customer's geometry.

The rfq-to-quote skill in the Claude for Manufacturing plugin calls this Path C1, and it generates nothing: no sketch, no extrude, no change to the geometry. With Fusion, Claude imports the STEP into a new document, runs integrity checks before and after, and reads bodies, bounding box, volume and faces read-only. Holes, pockets and faces it recognises are readings to confirm at Gate 3, the estimator's review. Every datum is `inferred`, since a STEP file identifies none. The estimate carries:

```
origin: customer_step
cad_backend: fusion
```

STEP import through the connector is unverified, and Claude says so on the line. If a drawing also came with the file, the line is C2, built from the drawing, because the drawing is the geometry.